**Logging middleware, then timing middleware: what does the sequence look like?**

*I registered a logger and then a timer on my Anthropic Python SDK client. I assumed the logger would finish completely and then the timer would start. Right?*

No, the two are nested. SDK middleware is code that runs around each HTTP request, split into a "before" part (ahead of `call_next(request)`) and an "after" part (following it). With this registration, the logger wraps the timer:

```python
client = Anthropic(middleware=[logging_middleware, timing_middleware])
```

The steps happen in this sequence:

1. `logging_middleware` runs its "before" code.
2. `timing_middleware` runs its "before" code.
3. `timing_middleware` runs its "after" code.
4. `logging_middleware` runs its "after" code.

The HTTP client sends the request between steps 2 and 3. Your logger opens the sequence and also closes it.